**We're moving our MCP server from a local command to a hosted one. Does the Claude integration change?**

*Our Go app starts it today with `exec.Command` and converts the tools.*

It depends on who can reach the server. For a remote Model Context Protocol (MCP) server that the Claude API can reach, the feature to look at is the MCP Connector. What you have now is the other arrangement: your application connects an MCP session itself, and the Go SDK's `mcp` package (`github.com/anthropics/anthropic-sdk-go/v2/mcp`) converts that session's tools into tools for the beta tool runner with `mcp.NewBetaTool(mcpTool, session)`. Check first that the Claude API can reach the hosted server, since that is the condition for the MCP Connector.